The **Details** tab of a Claude deployment in the new Microsoft Foundry portal shows two values: **Target URI**, your endpoint URL, and **Key**, your API key. Reach it by selecting **Build**, then **Models**, and opening the deployment. The classic portal, which you see when the **New Foundry** toggle is off, is laid out differently. There you find and deploy models from **Model catalog**, and you view deployments with their endpoint details in **Models + endpoints**, under **My assets**.